# On-call runbook: tool errors in a Claude API agent

**Scope.** This runbook covers an agent on `claude-opus-5-6` with a hand-written tool loop. Client tools run in our code. Server tools, such as web search, are run internally by Claude, which folds their results into its response with no extra user interaction.

**Alert A: the weather backend returns HTTP 500.**

1. Confirm that the loop still answers every `tool_use` block. A failed client tool gets a `tool_result` block in a `user` message:

```json
{
  "type": "tool_result",
  "tool_use_id": "toolu_01A09q90qw90lq917835lq9",
  "content": "ConnectionError: the weather service API is not available (HTTP 500)",
  "is_error": true
}
```

2. Check that `tool_use_id` equals the `id` of the call being answered and that `content` holds the error text.
3. Expect one of two outcomes. Claude can issue a new `tool_use` block to try again, or it can tell the user what happened.
4. Verify that the retry limit in our loop is active. Repeated calls are possible, so the loop has to cap them.

**Alert B: Claude sent an invalid call to a client tool.** The flag is the same. `is_error` is set to `true` for an invalid call as well as for a tool that throws while running.

**Alert C: web search hit a network issue.** Send nothing. `is_error` results are never sent for server tools. The API places the error inside the search tool's own result block, so look there when investigating. In most cases Claude moves on with a different approach or explains the problem to the user.